Common workflows and Best practices are two of Anthropic's published resources for Claude Code, and they answer different needs. Common workflows gives step-by-step guides for the core tasks. Best practices covers prompting patterns and project setup. Both are among the resources whose patterns the Claude Code prompt library, Anthropic's page of copy-paste prompts, draws on for its entries.